**Which parts of the `file` object can my schema mark as required?**

*Specifically the labels and the content. We don't send file contents to our Inference hooks server.*

Mark both as required. Every file frame that Inference hooks (Claude Enterprise only; file checks are in beta) sends your AI security server includes `sensitivity_labels`, reporting what Anthropic found when it looked for labels, and `content`, holding either the file or the reason it isn't sent. With **Send file content** off, the two fields can look like this:

```json
"sensitivity_labels": {
  "type": "found",
  "labels": [{
    "type": "mip",
    "label_id": "33333333-3333-3333-3333-333333333333",
    "entra_tenant_id": "44444444-4444-4444-4444-444444444444"
  }]
},
"content": {"type": "not_sent", "reason": "not_enabled"}
```

A `mip` label is a Microsoft Purview Information Protection label.